# How to deploy Claude Desktop on 3P with the offline installer

Confirm the system requirements first. Four steps then put Claude Desktop on third-party (3P) onto an air-gapped network.

**1. Download from a connected machine.** Pick the fixed URL for the platform and architecture:

| Platform | Format | URL |
| - | - | - |
| Windows x64 | `.msix` | `https://claude.ai/api/desktop/win32/x64/offline/latest/redirect` |
| Windows Arm | `.msix` | `https://claude.ai/api/desktop/win32/arm64/offline/latest/redirect` |
| macOS Apple silicon | `.dmg` | `https://claude.ai/api/desktop/darwin/arm64/offline/latest/redirect` |
| macOS Intel | `.dmg` | `https://claude.ai/api/desktop/darwin/x64/offline/latest/redirect` |
| Ubuntu x64 (beta) | `.deb` | `https://claude.ai/api/desktop/linux/x64/offline/latest/redirect` |
| Ubuntu Arm (beta) | `.deb` | `https://claude.ai/api/desktop/linux/arm64/offline/latest/redirect` |

On Linux, download the package's signature as well and check it.

**2. Turn off automatic updates.** Set `disableAutoUpdates` to `true`. The update feed is out of reach from an air-gapped network, so new versions arrive when you push each new offline installer through your MDM (device management system).

**3. Turn off or mirror the model catalog.** Either set `modelCatalogEnabled` to `false`, or point `modelCatalogUrl` at a mirror inside your network. If you do neither, the app keeps asking `downloads.claude.ai` for the catalog.

**4. Carry the installer across the boundary.** Use your usual software-distribution process. What happens next on Windows depends on the device. Where the app is absent, provision the package for all users. Where the standard package is already present, use the procedure for replacing the standard package with the offline package, which begins by listing the packages on the device. Linux devices have their own procedure for installing the offline package.